**Keeping Claude Code and a self-hosted Claude Managed Agents server apart on one laptop**

Priya writes code with Claude Code and also works against her team's self-hosted Claude Managed Agents server with the `ant` CLI. She has run `cma-server-admin login`, which opened her identity provider's sign-in page in a browser and left her with an `ant` profile named `cma-server`. Her setup now follows three habits.

*One terminal belongs to the server.* In it she runs:

```bash
export ANTHROPIC_BASE_URL=https://cma.example.com
```

The value matches the URL she gave to `login`. When she closes the terminal and opens a fresh one for the server, she types the line again, because each new terminal needs it.

She does not treat the profile as a substitute for the variable. With `ANTHROPIC_BASE_URL` unset, `ant` can direct a request to `api.anthropic.com` whether the profile was passed on the command line or activated. A key, a secret, or any other data in that request would travel to the same place.

*Claude Code runs somewhere else.* It reads `ANTHROPIC_BASE_URL` too, so she never starts it in the server's terminal. `docker compose` reads the variable as well and stays out of that terminal for the same reason.

*The default profile is not `cma-server`.* She leaves a different profile as the default and passes `--profile cma-server` to the `ant` commands that should use her login. If `cma-server` were the default, Claude Code could send her identity provider token to the Claude API.